**Q: I assume I need to install a GitHub App or store a personal token as a secret before bump-plugin-shas can open PRs. Correct?**

No, neither is required. A workflow that uses the `bump-plugin-shas` action from anthropics/claude-plugins-community, which refreshes pinned SHAs for external plugin marketplace entries, needs only two permissions:

```yaml
permissions:
  contents: write
  pull-requests: write
```

There is no app to install and no secret beyond the default token. The action's `github-token` input defaults to `${{ github.token }}`, so you can leave it unset. The action works without an app because it validates each plugin inline before opening the pull request.